**I have the ID of a role in our organization. How do I look up just that one role through the Claude API, and does it work on any plan?**

Send `GET /v1/organizations/rbac_roles/{rbac_role_id}` to `https://api.anthropic.com`, putting the role's ID in the last part of the path. This endpoint is called Get RBAC Role, and it retrieves a single RBAC Role by its ID.

It does not work on every plan. Get RBAC Role is part of the RBAC Roles API, a beta organization API, and that API is available only to Claude Enterprise organizations. If your organization is not a Claude Enterprise organization, the endpoint is not available to you.